An IT administrator at a furniture retailer keeps an inventory of the tools the web team uses and the addresses they talk to. A colleague has asked to add a website traffic reporting plugin to Claude, and the administrator needs to record where it connects. The plugin is Windsor.ai for Organic Traffic, and its Claude marketplace listing gives the answer under "What's included": it has a connector named Windsor Organic Traffic, which connects to mcp.windsor.ai. The two names differ slightly, so the inventory entry should keep them apart. Windsor.ai for Organic Traffic is the whole plugin, which also contains skills, slash commands and an agent. Windsor Organic Traffic is the connector inside it, and mcp.windsor.ai is the address to write down.